An engineer on a museum's collections team has heard of a way to improve document search by adding context to each piece of text before embedding it. He wants to learn the method, try it on sample material and then check the results, but he doesn't know which files to open.

The `capabilities/contextual-embeddings` directory of Anthropic's claude-cookbooks GitHub repository holds a guide to this technique, called contextual embeddings, for retrieval-augmented generation (RAG). Each of his three needs matches one item in the directory. For the lesson itself, he opens `guide.ipynb`, the main tutorial notebook. For sample material, he looks in `data/`, which holds data files for examples and testing. For checking results, he turns to `evaluation/`, which contains evaluation scripts that use Promptfoo. The instructions for the evaluation are kept in a separate file, `evaluation/README.md`.